Halfway through an eval run for a recipe-scaling assistant built on Claude, the developer peeks at the results. The first 30 of 80 cases beat the baseline, so she messages her cofounder that the new prompt works. When the batch finishes, the round is slightly worse than baseline.

The `/claude-api hillclimb` workflow, in which a Claude app is changed and re-scored against a fixed eval each round, guards against this mistake. A round's score should not be reported until every eval case has landed. The reason is that a partial read can show a sign that flips once the batch finishes, so an apparent gain becomes a loss or the reverse. When a score has to be shared mid-run anyway, it is flagged as `N/total`, the count of finished cases over the full count. Her early message should have carried the label `30/80`.